**Q: I'm new to this. Auto-generated slides I've seen often have headings running off the edge and boxes stacked on top of each other. Does the Market Researcher's competitive-analysis skill tell Claude to look for that?**

Yes. The competitive-analysis skill, found in the Market Researcher agent plugin of Anthropic's financial-services GitHub repository, ends with a quality checklist, and one of its four categories is layout. Before finishing a competitive landscape deck, Claude is told to confirm three things. Titles must fit without overflow. No elements may overlap. All text must stay within its containers, with no clipping. The two problems you describe, runaway headings and stacked boxes, fall under the first and second of those checks.